**Q: So the claims ledger in `/math-proof:siege` is append-only, even when an entry turns out to be false?**

A: That's right. The math-proof plugin's siege skill keeps a numbered ledger of claims, each marked PROVED, REFUTED or OPEN. Unlike the running summary, which the judge sub-agent rewrites every round, the ledger is never rewritten. The lines the judge writes are appended verbatim, and the numbering is added for it. An existing entry is removed from force only by appending an explicit RETRACT line that names the entry's number, in this form:

```
RETRACT 4: one-sentence reason entry 4 no longer stands
```

Entry 4 stays in the file as written, and the later line records that it no longer stands.